**Can my app read a hook's `systemMessage` from the message stream? I want every hook decision to show up in my dashboard. Using the Claude Agent SDK.**

Only in some cases. `systemMessage` is the hook output field that shows a message to the user. On Claude Code v2.1.227 or later, it can surface in the message stream as an `SDKInformationalMessage`, but whether it does depends on the event the hook is attached to. The Claude Code hooks reference describes, for each event, how output surfaces.

Since you want every decision, don't build the dashboard on the stream. To surface hook decisions to your application reliably, log them separately or send them through a dedicated output channel.